The `tabular-review` skill in Anthropic's `corporate-legal` plugin finishes with a summary. It reports the verification workload as per-column counts of cells in three states: `not_present` (the document was read and the clause is absent), `unclear` (something is there but cannot be classified confidently) and `needs_review` (a human must make the call). The summary also lists the flagged columns, says where the files are, and reminds the reader that every cell is a lead, not a finding.